Ticket sales for Sunita's music festival arrive in bursts, and last year the account pages slowed badly. As she drafts a request for a new backend, she wonders how to ask for speed in more useful terms than "make it fast".

Five performance considerations appear in the sample REST API prompt for Claude Code in Anthropic's guide "Scaling agentic coding across your organization": database connection pooling, efficient query patterns with proper indexing, response caching where appropriate, request timeout handling, and memory usage optimization. Caching comes with that qualifier, so it is not requested for every response.

The prompt's database instruction reads: "Create PostgreSQL tables with proper indexing, constraints, and relationships. Include migration scripts for easy setup." Indexing therefore shows up twice, for queries and for tables. Sunita can name these techniques in her own request, which gives her developer specific items to look for in the result.